A product manager has just generated a status page for an upcoming launch and wants to reread it herself before the marketing team sees it. Her question is whether the link is already open to everyone the moment it goes live.

It is not. The project-artifact plugin publishes its page with Claude Code's built-in `Artifact` tool, which puts it at an address of the form `claude.ai/code/artifact/...`. That page is private to the person who published it until they share it. When she is satisfied with the draft, she opens it in the claude.ai viewer and shares it with her teammates from there. Until she takes that step, the marketing team cannot see the launch page.